**`"Null": s3:if-none-match: "false"` reads like a double negative to me. What does it enforce in the EFS bucket policies?**

It makes the `If-None-Match` header mandatory on the write, so that S3 refuses a write onto an object name that is already taken. In the role policies for a customer-held Amazon S3 bucket with Claude Platform's Enterprise Frontier Safeguards (EFS), it looks like this:

```yaml
"Null":
  s3:if-none-match: "false"
```

The condition applies to four kinds of write: transcripts under `transcripts/*`, setup probes under `transcripts/test-setup/*`, review summaries under `review-summaries/*` and review notices under `review-notices/*`. Review cases are the exception. The review role's `s3:PutObject` statement for `review-cases/*` has no such condition, so those writes are not required to carry the header.